A developer on a photo-archiving service has two leftovers in an agent's sandbox: a worker process that uses `ANTHROPIC_ENVIRONMENT_KEY`, and a setup script that saves credentials into a vault. Both are on the list of calls to move, and neither returns anything the agent needs mid-session.

For Claude Managed Agents (beta), where the Claude API rejects some calls from `limited` cloud sandboxes, each has a destination. The first process is a self-hosted worker, and it should run on the developer's own infrastructure.

The setup script falls into the catch-all group. Custom tools handle results the agent needs during a session, and multiagent orchestration can handle passing work between agents. All other calls, including those that save vault credentials, should be made from the developer's own machine, CI or servers. A CI job would suit the setup script.